**Session tool runner and event loop: a table of duties**

The session tool runner, created with `client.beta.sessions.events.tool_runner` in the Anthropic Python SDK's beta namespace, takes over part of the client work for a Claude Managed Agents session. It runs beside an event loop that the developer writes, and the duties split as follows.

| Duty | Owner |
|---|---|
| Execute allowed custom tool calls | Runner |
| Send the results of those calls | Runner |
| Reconnect the runner's stream | Runner |
| Send the `user.message` | Developer's loop |
| Show the agent's messages | Developer's loop |
| Send tool confirmations | Developer's loop |

The developer's loop also reconnects its own stream until the turn is over.